Field technicians who service elevators want a short digest of each new maintenance bulletin. The bulletins are PDFs, and the company's Ruby backend has already uploaded one through `client.files.upload`, the Files API method in the Anthropic Ruby SDK 1.64.0 or later, keeping the returned object in `file`. What remains is sending the PDF and the instruction in one request.

A user message's `content` can be an array of content blocks, each a hash with a `type`. The PDF gets a `"document"` block whose source has type `"file"` and carries `file.id` as `file_id`. A `"text"` block beside it holds the instruction. No beta header is needed.

```ruby
message = client.messages.create(
  model: :"claude-opus-5-6",
  max_tokens: 16000,
  messages: [{
    role: "user",
    content: [
      { type: "document", source: { type: "file", file_id: file.id } },
      { type: "text", text: "Summarize this document." }
    ]
  }]
)
```